**What are the actual commands to go from QuickDesign segments to one 4K file?**

The QuickDesign skill's pipeline generates segments, joins them with ffmpeg, and upscales once with Topaz:

```bash
# generate segments at native resolution
quickdesign video generate ... -o seg1.mp4
quickdesign video generate ... -o seg2.mp4

# concat (mux-only, no quality loss)
ffmpeg -f concat -safe 0 -i concat.txt -c copy final.mp4

# upscale ONCE
quickdesign video upscale ./final.mp4 \
  --provider topaz --resolution 4k -o ./final-4k.mp4 --wait
```

The `...` stands for your own generation options. The skill describes the ffmpeg join as mux-only, with no loss of quality. The last command sends `final.mp4` to the Topaz provider at 4K and writes the result to `final-4k.mp4`.